**How to fill the provenance and commercial fields of a supplier bid**

These steps follow the supplier-bid contract in the claude-for-manufacturing plugin, which governs the record that the `supplier-quote-request` skill writes when it ingests a supplier's response.

1. **Note how the bid arrived.** Set `received_via` to one of `email`, `pdf`, `spreadsheet` or `pasted`.
2. **Say where it can be found.** In `source_ref`, give the file name and page, the sheet and row, or the email subject and date.
3. **Date it.** Take `received_at` from the email header or the file. If neither dates the bid, write null with the reason. Stamp `ingested_at` with the time the record is written. Both are timestamps with a zone, and all four provenance fields are required.
4. **Copy the currency.** Enter the ISO code the supplier stated. An unstated currency leaves `currency` null; the country where the supplier is based is not evidence.
5. **Fix the validity.** If the bid names a date, put it in `validity_until`. If it names a period, convert that period to a date in code, counting from `received_at`, and show both forms.
6. **Record order and freight terms.** The minimum order quantity goes in `moq` with its unit in `moq_uom`, and the Incoterm or freight term goes in `freight_basis`, each as stated.
7. **Handle tooling.** Enter one-time tooling or NRE in `tooling_price`. Use `0` solely when the supplier wrote that none is needed, and quote that wording in `tooling_note`. Mark `tooling_in_unit_price` true if tooling was folded into the piece price, or null if the bid is silent. Put the stated final owner in `tooling_ownership`.